# Troubleshooting `anthropic_beta_tunnel`: questions and answers

These answers concern the `anthropic_beta_tunnel` resource of the Anthropic Terraform provider, which manages an MCP tunnel: a way for Anthropic to reach MCP servers inside a private network.

**The tunnel exists, so why does it refuse MCP traffic?**
Check for a certificate. A tunnel turns MCP traffic away until it has one, and the provider manages certificates with the `anthropic_beta_tunnel_certificate` resource.

**Which MCP server URLs use the tunnel?**
Those whose host is a subdomain of the tunnel's `domain`, the hostname that Anthropic assigns to it.

**Where does Terraform keep the tunnel's token?**
It keeps no copy. The token is not one of the resource's attributes, and it has to be obtained from the Console or the API.

**What is sent in the `anthropic-beta` header?**
Three things are combined: `mcp-tunnels-2026-06-22`, which is always sent; the `betas` set on the provider; and the values in the resource's optional `betas` argument, a list of strings. There is no need to add `mcp-tunnels-2026-06-22` to that list.

**Does editing `betas` re-create the tunnel?**
No. When the list is the only thing that changes, Terraform updates the resource in place.

**The API no longer accepts a value in `betas`. What now?**
Correct the list in the configuration, then apply without the refresh step:

```shell
terraform apply -refresh=false
```